**Whose job is it to hold a payment until sign-off?**

*Claude Platform, async tools. Mine or the model's?*

Yours. When a risky step such as a deploy, refund or payment needs an approval or a check first, your application's own code has to enforce that requirement. An async tool is one whose result can arrive much later in the conversation than its call, and Claude keeps working while that call runs. It can therefore call the payment tool before the sign-off has come through. Claude's reading of a tool result isn't something to rely on for holding the step back, so put the condition in the function that runs the payment and have it refuse when the approval or check hasn't passed.